**Is the Snagajob plugin for Claude a fit? A short decision guide**

*What kind of work are you after?* According to its Claude marketplace listing, the Snagajob plugin serves people seeking a first job, a side gig or a full-time hourly role. The jobs it searches are hourly and part-time ones, so it matches a search for that kind of work.

*What do you want to know before applying?* In the conversation, the plugin shows a job's details along with pay, hours and shift information, plus details about the employer. Someone looking for a side gig, for example, can check the shifts and hours in the chat to see whether they fit around other commitments, and a first-time job seeker can read the pay and employer details before deciding to go further.

*Where do you expect to apply?* Applying happens on Snagajob. The chat is where you find and review jobs, and you head to Snagajob when you are ready to put in an application.

*Which tools does it add?* The listing names two:

- `search_jobs`
- `get_job_details`

The plugin suits a person who wants hourly work, would like to search and review openings inside a Claude chat, and is prepared to go to Snagajob for the application.